**Reading a performance figure above 100%**

A part that ran faster than its standard time produces OEE performance above 100%, and the usual explanation is that the standard is wrong. The standard matters because it supplies the ideal cycle time in the formula:

```
Performance = (ideal cycle time × total count) / run time
```

That time comes from the routing for the operation, so stale or missing routing standards leave performance uncomputable. Claude for Manufacturing's `daily-production-report` skill sets out these rules and has an over-100% result reported as a finding about the standard.